**Q: Did Sentry's own customers have anything to do with it adopting Claude Managed Agents? I assumed they might have been asking for something like that.**

Your assumption holds. Anthropic's case study on Sentry, the software monitoring platform, describes pull from the customer base as one of the reasons. Many Sentry customers were already using Claude Code for local and cloud-based development, and they wanted an experience that bridged Sentry's debugging capabilities with Claude's coding strengths. That demand came alongside a technical reason: Claude Managed Agents provided the secure agent runtime, sandboxing and lifecycle management Sentry needed to extend Seer, its AI debugging agent, from diagnosis to automated fixing.